**Q: Someone told me Claude "works with Slack." Does that mean I chat with it in Slack, or that it can read my Slack?**

Both exist, as two different things. Claude Tag puts Claude inside your Slack workspace, and an admin sets it up once for the whole team. The Slack connector works from the other direction: you stay in claude.ai, and Claude searches your workspace's channels, direct messages, and files to get context for its answers.

Pick Claude Tag if you want Claude present in Slack itself. Pick the Slack connector if you want your claude.ai conversations to draw on what was said or shared in Slack. Each is available on Team and Enterprise plans, and the connector also needs the Claude app in Slack installed first.